Displaying a readable phase name during a dynamic workflow run in Claude Managed Agents (beta) takes a lookup. Keep the `phases` list from the run's `workflow_run.created` event, then match an entry's `id` against the `workflow_run_phase_id` that arrives, together with `workflow_run_id`, on `workflow_run.phase_started`. The lookup is needed because the start event omits the name. A match always exists today, but the API doesn't promise it, so fall back to showing the id.